Code that inspects `tool_use` blocks from the Claude Messages API will see one of two names for text editor calls, depending on which version was declared in `tools`. A call labeled `str_replace_editor` belongs to the `text_editor_20250124` type. A call labeled `str_replace_based_edit_tool` belongs to either `text_editor_20250429` or `text_editor_20250728`, since those two share a name. Moving from `text_editor_20250124` to one of the other two therefore means changing `name` along with `type`.

```json
"tools": [
  {"type": "text_editor_20250728", "name": "str_replace_based_edit_tool"}
]
```